**Q: I set a connector to "Always ask" on a Claude Enterprise custom role, which should force a prompt everywhere. A developer's Claude Code session ran a tool with no prompt. How?**

"Always ask" has an exception. Normally it keeps every tool available, makes members confirm each call, and removes "Always allow" from their personal approval menu for those tools. However, it adds no confirmation in Claude Code sessions in Claude Desktop that run locally or over SSH.

In those sessions, Claude Code's own permission mode and saved rules decide, so a tool can run without asking. That holds unless your organization-wide tool policy is also set to "Always ask." Check that policy under Organization settings > Connectors.